Ken was named tenant administrator of his agency's Claude for Government deployment this morning. The agency's login system isn't hooked up yet, so he doesn't see how he can get in to hook it up. Meanwhile, an eager analyst down the hall reports that she can't sign in either.

Before single sign-on is connected, Claude for Government admits only two kinds of people: tenant administrators and Primary Owners. They get in through an emailed link. Ken asks for one on the sign-in page, which emails it to him, and the link can be used a single time.

The analyst holds neither role, so the emailed link isn't open to her. She has to wait until Ken connects single sign-on, which he can do in the Single sign-on step of the tenant setup wizard.